# Five mistaken assumptions about Claude pricing and access

**"A prompt cache hit is always a tenth of the input price."** A hit is a request reading content that prompt caching stored earlier, and its price per million tokens (MTok) depends on the model:

| Models | Multiplier on base input | Price |
| --- | --- | --- |
| Claude Fable 5.2, Mythos 5.2 | 0.025x | $0.20/MTok |
| Claude Fable 5.1, Mythos 5.1 | 0.025x | $0.25/MTok |
| Claude Opus 5.6, Opus 5.5 | 0.05x | $0.20/MTok |
| Claude Sonnet 5.6, Sonnet 5.5 | 0.05x | $0.10/MTok |
| Every other model | 0.1x | Varies with base price |

**"Caching needs many reuses before it pays."** One read is enough for the 5-minute cache to save money. The 1-hour cache needs two.

**"A model with a listed price is open to any organization."** Claude Mythos 5.2, Mythos 5.1 and Mythos 5 have limited availability. Only organizations verified through one of Anthropic's verification programs, the Cyber Verification Program for example, can use them. The way in is to apply to the program that covers the use case.

**"Older models ignore `inference_geo`."** This parameter selects US-only or global inference, and it is supported from Claude 4.6 onward. An earlier model such as Claude Haiku 4.5 always uses standard pricing, and a request to it that contains the parameter fails with a 400 error.

**"Each model has one Batch API rate."** The Batch API handles requests asynchronously at a discount, and Claude Haiku 5.5 has two sets of batch prices. Prompts up to 100,000 tokens cost $0.05 input and $0.25 output per MTok. Prompts over 100,000 tokens cost $0.25 input and $1.25 output, five times as much.